Key Metrics in the data-context-extractor skill's domain template (Anthropic's Data Analyst plugin) is a table that gives each metric's definition, the table it is drawn from, its formula, and notes or caveats:

```markdown
| Metric | Definition | Table | Formula | Notes |
|---|---|---|---|---|
| [METRIC_1] | [DEFINITION] | [TABLE] | `[FORMULA]` | [CAVEATS] |
```

Related Dashboards, which is optional and comes last in the template, is another table. It lists every dashboard along with its link and what to use it for.